Sites in a dermatology trial will report side effects in all sorts of wording. The clinical data manager wants to know how those reports get standardized, which summary tables to prepare, and whether the arms are compared with p-values.

Section 9.4.4 (Safety Analyses) in Anthropic's clinical-trial-protocol skill, from anthropics/life-sciences, codes all adverse events (AEs) with MedDRA by System Organ Class and Preferred Term. Summary tables give the frequency and percentage of participants with any AE, treatment-related AEs (Possible, Probable or Definite relationship), CTCAE Grade 3–4 AEs, serious AEs, AEs leading to dose reduction, AEs leading to treatment discontinuation, and fatal (Grade 5) AEs. The denominator is the number of participants in the safety population.

On p-values, the answer is no. Comparison between arms is descriptive only, with no formal statistical testing, though a risk difference may be calculated if clinically relevant.